Ninety seconds is the figure Anthropic uses to illustrate a good first session with Claude Cowork: a newcomer who types `/morning-briefing` and receives something useful in that time returns tomorrow. Someone who opens the tool and has no idea what to do simply shuts it, which Anthropic calls the cold-start problem. The remedy given in "Deploying Claude across your organization" is for a rollout's early-adopter champions to begin with pre-configured plugins. An open-source library from Anthropic offers plugins for functions including sales, legal, finance, marketing, product and HR.